**The description field of a Claude tool**

The `description` in a Claude API tool definition is the text Claude reads when deciding whether to call that tool, so it should be specific. Vague descriptions are the number one reason agents misfire. Two precise examples:

```typescript
description: "Get today's current weather for a city."
description: "Get the weather forecast for the next few days for a city."
```

The first belongs to `get_weather` and the second to `get_forecast`. Asked about Denver's weather today and over the next few days, `claude-sonnet-5` maps each part of the question to the matching description and calls both tools.